**Fetching a Workspace from a shell with an Anthropic API key**

Someone with an API key and a Workspace ID can read that Workspace from the command line. The key travels in the `Authorization` header after the word `Bearer`, and the ID ends the URL on the host `api.anthropic.com`:

```bash
curl https://api.anthropic.com/v1/organizations/workspaces/$WORKSPACE_ID \
    -H 'anthropic-version: 2026-10-21' \
    -H "Authorization: Bearer $ANTHROPIC_API_KEY"
```

This request invokes the Claude API's Get Workspace endpoint, which sits among the beta organization workspaces endpoints.